**Five Mistaken Assumptions About Claude Managed Agents Streams**

Each belief below breaks a client of the Claude Managed Agents beta. "Previews" means the `event_start` and `event_delta` events that carry assistant text ahead of the buffered `agent.message`.

**"Connecting shows me where the session stands."** The event stream sends only what occurs after it opens, with no replay of current state or history. Earlier events, fast status transitions included, must be read by listing the session's events.

**"Send and connect can go in either order."** In TypeScript, with `openStream` and `sendMessage` as the application's own wrappers around the stream and send calls, the correct order is:

```ts
const stream = await openStream(sessionId);
await sendMessage(sessionId, text);
```

Reversed, any event emitted before the stream opens never arrives on it.

**"Previews are enabled for the session."** `event_deltas[]` is set per connection. A stream that delivers buffered events without previews either did not opt in or is reading a thread other than the one that ran the turn. `GET /v1/sessions/{sid}/threads` shows which thread ran.

**"Reconnecting resumes the preview."** Deltas reach only the connection that opted in, while it stays open, on session-level and thread streams alike. A connection opened after a model request started gets no deltas for that in-flight event.

**"When deltas stop, the reply is finished."** Delivery is best effort. Under load the server may shed deltas, leaving the client with a contiguous prefix and nothing further for that event. The complete text comes in the buffered `agent.message`, and only that message should be treated as final.